**Annotated setup: one Go program, three places to run it**

A Go program calls Claude Models on Google Cloud (Anthropic managed), the Claude API that Anthropic operates and that customers reach through a Google Cloud project. Its SDK client is in beta. The construction code holds no credential:

```go
import "github.com/anthropics/anthropic-sdk-go/v2/googlecloud"

client, err := googlecloud.NewClient(ctx, googlecloud.ClientConfig{})
```

Two variables say where requests go:

```bash
export ANTHROPIC_GOOGLE_CLOUD_PROJECT=my-project
export ANTHROPIC_GOOGLE_CLOUD_WORKSPACE_ID=wrkspc_...
```

Requests are authorized with a Google access token, which the client fetches through Application Default Credentials (ADC). What ADC draws on depends on the environment:

| Where the program runs | What supplies the credential |
|---|---|
| A developer's laptop | `gcloud auth application-default login` |
| Google Cloud | The attached service account |
| A machine that holds a key file | The file named by `GOOGLE_APPLICATION_CREDENTIALS` |

ADC also covers Google's Workload Identity Federation and service account impersonation.

No Anthropic API key belongs in any of these environments. The platform has none, and the Claude Console cannot issue one for this organization. Leftover values of `ANTHROPIC_API_KEY`, `ANTHROPIC_AUTH_TOKEN` and `ANTHROPIC_BASE_URL` change nothing, since the SDK client disregards all three.

Each environment may present a different identity, so a program that works on the laptop can get a 403 once deployed. That response can come from Google. Confirm that `claude.googleapis.com` is enabled on the project and that the deployed identity has `roles/claude.user` or `roles/claude.admin`. Organization-level routes, whose paths start with `/v1/organizations/`, need the admin role. A 404 `not_found_error` for a model has a different cause: the organization lacks access to that model, and the program has to request another.